The `/claude-api prompt-audit` command in Claude Code detects conflicting rules and scaffolding that fights the model. In a support-desk example for Claude Opus 5, it found a rule to confirm before every refund set against one to process every eligible refund immediately, and a complete recap demanded alongside a three-sentence maximum. It also flagged a `<scratchpad>` with "reason step by step," which is now a request parameter and not prose. A mandatory 6-step procedure plus "investigate fully" was flagged for forcing four tool calls on a "where's my package" ticket.